**Q: Total beginner here. I'm following the Claude Cookbook's LlamaIndex RAG example in Python, and I can't see where my Claude API key goes. The line that creates the model only has a model name in it.**

The key goes into an environment variable, which is a named value that the running process can read. The notebook "RAG pipeline with LlamaIndex" (published March 1, 2024) sets `ANTHROPIC_API_KEY` right after installing its packages:

```python
import os
os.environ["ANTHROPIC_API_KEY"] = "YOUR Claude API KEY"
```

Replace the placeholder text with your own key. This cell comes before the model setup, where the notebook creates the LlamaIndex LLM for Claude Opus 5.5 without passing a key:

```python
from llama_index.llms.anthropic import Anthropic
llm = Anthropic(model="claude-opus-5-5")
```